**`/invite @Claude` and linked threads in Claude Tag**

`/invite @Claude` adds Claude to a Slack channel, and it is the fix when Claude Tag says it can't read a link to a thread in a public channel. Run it in the linked public channel, because Claude has to be a member there to read the thread. Private channels follow a stricter rule: Claude can read their threads only from inside that channel. Forwarding the messages instead of linking to them is the other remedy when a link can't be read.